# Profiles and the life of a credential in the Anthropic C# SDK v13

A profile is a named source of credentials on disk, and C# code for the Claude API can select one explicitly or through the environment. The two routes differ in priority.

The explicit route is `AnthropicCredentials.Resolve(profile: "name")`. In v13 it returns the credentials of the named profile when `ANTHROPIC_API_KEY` or `ANTHROPIC_AUTH_TOKEN` is set, so those variables cannot displace it. This mirrors the general rule for API version `2026-10-21` in the C# v13, Go v2 and Java v3 SDKs: a credential passed in code is the only one used, and the client reads no other from environment variables or from a profile on disk.

```csharp
AnthropicClient client = new() { AuthToken = token };
```

The client above authenticates with `token` whatever the environment holds. Older releases in other languages were less strict. Go v1 let the two variables win over its config, profile and federation options, and Java v2's `fromEnv()` could send a key or token it found in addition to, or in place of, the one set in code.

The environment route is the `ANTHROPIC_PROFILE` variable, which applies only when code passes no credential and neither of those two variables is set. The v13 client performs this lookup at first use. A misspelled profile name therefore raises its exception from the first request, where it previously came from the `AnthropicClient` constructor.

Copies inherit the client's credential. When a `WithOptions` modifier passes none, the copied client keeps the original's credential, `BaseUrl` and `ExtraHeaders`, including when the modifier returns a new `ClientOptions`.